The Policy tab, found in Organization settings > Plugins & skills, holds two controls for Claude's Team and Enterprise plans. One governs Claude Skills, the packaged instructions that Claude applies to matching tasks. The other is Code execution and file creation, the setting that Skills need in order to run. Both are in the hands of an organization Owner.